The admin screen of a sailing club's identity server offers a dropdown for token signing, currently set to `HS512`. A volunteer building a race-report writer wants those tokens to authenticate it to the Claude API and wonders whether the setting matters.

It does. Workload Identity Federation, which swaps an identity provider's JWT for a short-lived Anthropic access token, accepts only asymmetric signatures from the RSA and ECDSA families:

- RS256, RS384, RS512
- PS256, PS384, PS512
- ES256, ES384, ES512

`HS512` is an HMAC algorithm, and Anthropic refuses it along with `HS256` and `HS384`. The algorithm `none` is refused too.

The volunteer can pick any of the nine accepted values, such as `ES384`. Each token's header must then carry a `kid` that matches a key in the issuer's JSON Web Key Set (JWKS).